An auction house streams live sales through Zoom on its website, and the same page carries a checkout frame and preview videos from outside providers. Its developer wants Zoom's advanced video features without giving up those embeds.

The Zoom plugin in Anthropic's knowledge-work-plugins repository describes a fitting method for the Meeting SDK Web: Document-Isolation-Policy. It enables SharedArrayBuffer, the web API for shared memory in JavaScript that features like gallery view of up to 25 videos require. The server sends one of two header values:

```
Document-Isolation-Policy: isolate-and-require-corp
# OR
Document-Isolation-Policy: isolate-and-credentialless
```

According to the plugin's reference, this method allows embedding third-party iframes, videos and payment gateways. The limit is browser coverage: it works only on desktop Chrome and Edge, version 137 or later. Bidders on other browsers or on phones fall outside what this method supports.